At midday, an IT administrator named Priyanka pushed a new file to every developer laptop to govern which external tool servers Claude Code loads. Many developers already had sessions open, and she wanted to know whether those sessions were covered.

Her file was `managed-mcp.json`, which administrators add to manage MCP servers. Claude Code 2.1.326 (November 16, 2026) changed how it is handled when it appears in the middle of a session: it may apply at the next check. That is not a promise of full coverage. For the file to apply in full, open sessions must be restarted, so Priyanka should ask everyone with a running session to restart it.

That release also added a message that explains why MCP servers stop loading when an administrator adds `managed-mcp.json` during a session.